**Q: If I use the Intuit Accountant Suite plugin for Claude, I assume I have to start a new chat every time I move to a different client?**

That assumption is mistaken. The Claude marketplace listing for Intuit Accountant Suite says you can switch between clients in one conversation. You could look at one client's books, then turn to another client's, without opening a separate chat. The listing adds that this happens with the same role-based access, meaning the permissions tied to your role stay in force as you move from client to client. Those permissions come from your firm, since the plugin brings firm permissions into Claude along with the client books.